**Is a quick plugin rollback worth a permanent pin?**

Members who lost a plugin to a content scan can have it back before any fix exists, at the price of a permanent pin. Once a plugin is pinned, a corrected version does not reach members until someone chooses to serve it. The option exists when the plugin is organization-owned and sits in a `manual` marketplace, and it needs an earlier version that is not withheld by its own scan. In Claude Platform's Plugins API, the rollback is made by setting `served_version_id` to that earlier version.